On her first day back from leave, Ingrid, a data analyst, finds Claude Code refusing every prompt with `Invalid API key · Fix external API key`. She doesn't remember how the tool was authenticated.

A short checklist narrows it down:

1. Run `/status` to see which credential source Claude Code is actually using.
2. Check the key for typos, and confirm in the Console that it has not been revoked.
3. If the key comes from an `apiKeyHelper` script, which is a command Claude Code runs to obtain a key, run that script directly and confirm it prints a valid key on stdout.

Ingrid also has a Claude subscription and would rather use it. For that, she unsets `ANTHROPIC_API_KEY` and runs `/login`. If an `apiKeyHelper` setting is present, its output takes precedence over a saved login.